The Privacy Currency Watch, a reference file in Anthropic's privacy-legal plugin (claude-for-legal repository), tells any skill that reads it to check the last-verified date first. The file is stale when that date is more than 90 days old, and in that case the skill is to say: "The currency watch was last verified [date] — [N] months ago. I'm using it as a checklist of areas to search, not as a source of current status."